**How long do MCP tunnel credentials last in Claude Enterprise, and are there caps?**

*I've been assuming all of that sits on the Configuration page next to the chart values, but before we plan our rollout I'd like to be sure I'm reading the right thing.*

You want a different page. Credential lifetimes and maximums for MCP tunnels in Claude Enterprise are documented in the Limits and credentials reference, found at https://platform.claude.com/docs/en/agents-and-tools/mcp-tunnels/claude-enterprise/limits. The Configuration page's subject is proxy settings and chart values.

One maximum matters early in planning. A route maps a name to an internal server's URL, and with more than 100 routes the tunnel client can't connect. In that state none of its routes work, including the ones that you added first.